`EBUSY: Windows couldn't save the file` is an error that Claude Code can show on Windows when an edit to a file isn't saved. Recovery takes two steps, in this order. First, close any program that has the file open. Then ask Claude to edit the file again.